**I put `enforceConsoleSignInOrgList` in our bootstrap server's response for Claude Desktop on 3P and nothing changed. Isn't every key deliverable that way?**

Not this one. `enforceConsoleSignInOrgList` can be set only in an MDM profile. Claude Desktop ignores it in a bootstrap server's response, the local configuration file cannot carry it, and the Admin Console does not offer it. The key is a boolean, available since version 5.11492.0, and when it is on, only organizations in the Required organization list can sign in with Claude Console. It applies only where the profile sets `forceLoginOrgUUID` and uses Claude Console sign-in with the Anthropic (Claude API) provider. Before enabling it, update all devices and add your Claude Console organization's ID to the list.